**Q: I'm confused. The Claude Tag docs describe `Enable Claude Tag in Slack` at the top of the admin page, but the only switch I see with that name is on the Slack page. Is that the one?**

No, those are two different switches. When the Claude Tag docs mention `Enable Claude Tag in Slack` at the top of the Claude Tag admin page, they mean the switch labeled `Enable Claude Tag` there (`Enable Claude Tag for your organization` on the earlier admin page). On an Enterprise plan, that top switch must be on, or mentions and direct messages get a reply that Claude Tag is turned off for the organization. The switch named `Enable Claude Tag in Slack` on the Slack page is a separate control.